At a growing furniture company, one operations lead handles a little of everything: supplier relationships, writing down how processes work, rolling out changes to teams, estimating next quarter's capacity, and keeping track of compliance items. He wants ready-made help in Claude Cowork aimed at this kind of work, so that he does not have to start from a blank prompt each time.

The Operations plugin for Claude Cowork is the match. It is built for optimizing business operations and covers five areas: vendor management, process documentation, change management, capacity planning and compliance tracking. He adds the plugin and gets its skills, which he runs as slash commands in Cowork. Two of them are /vendor-review, for evaluating a vendor, and /risk-assessment, for operational risks. If an admin manages plugins for his organization, the plugin may not be available to him yet.